# Comparing platform clients: credential rules that differ from the core client

Platform clients are the SDK classes that target a cloud platform, such as `AnthropicAWS` or `AnthropicBedrock`. In the SDKs for Claude API version `2026-10-21`, they do not always behave like the core client, and the differences vary by language.

## Python v2: more lenient than the core client

The core `Anthropic` client raises `ValueError` when its constructor, or one `copy()` or `with_options()` call, receives two or more of `api_key`, `auth_token`, `credentials`, `config`, and `profile`. An argument of `None` is not counted. (Version 1 raised `TypeError`, and only among the last three.) Platform clients keep their own rules. `AnthropicAWS` takes `auth_token` beside `api_key` with no error, and the key is what it sends.

## TypeScript v1: only the platform's own credentials

The AWS, Bedrock, and Foundry clients and `AnthropicVertex` throw an `AnthropicError` when given a credential option they don't authenticate with. `AnthropicGoogleCloud` already worked that way. Two more changes apply:

- On the AWS and Bedrock clients, `apiKey: null` clears the key, and the client signs with AWS credentials.
- `AnthropicBedrock` stores its key in `client.apiKey`. Code written for v0 found it in `client.authToken`.

## Ruby: middleware goes on the request

The key now travels as `Authorization: Bearer <key>`. A middleware can move it back for a proxy or gateway that reads `x-api-key`:

```ruby
send_x_api_key = lambda do |req, nxt|
  next nxt.call(req) unless req.headers["authorization"] == "Bearer #{api_key}"
  nxt.call(req.with(headers: {**req.headers.except("authorization"), "x-api-key" => api_key}))
end
```

`Anthropic::Client.new` accepts it as `middleware:`, but `Anthropic::AWSClient` has no such argument. For that class, add `request_options: {middleware: send_x_api_key}` to each request.